**Q: I defined a server tool in a system message on turn five and sent that tool's beta header with that request. I can leave it off from turn six, right?**

No, keep sending it. In the Claude Messages API, the `inline-tools-2026-09-15` beta header lets a `tool_addition` block define a tool by value, meaning that the block carries the full definition. Dated tool types keep their own beta headers when they are defined this way. If the server tool requires a header of its own, that header goes on every later request in the conversation, and not only on the request that introduced the tool. In the Python SDK, leave the tool's header in the `betas` list of each later `client.beta.messages.create` call, alongside `inline-tools-2026-09-15`.